**Incident review: a rejected request after a web tool upgrade**

*What changed.* A team running a market-report service on the Claude API replaced `web_search_20250305` with `web_search_20260318`. They wanted dynamic filtering, in which Claude writes and executes code that trims search results before they enter the context window. The feature improves accuracy and token efficiency, and it is for Claude 4.6 and later models, Fable and Mythos included. The version they were leaving is still available but has no dynamic filtering; the capability begins with `web_search_20260209` and `web_fetch_20260209` and is built into later versions.

*What broke.* The API rejected the upgraded requests. The `tools` array still held a code execution tool older than `code_execution_20260120`, and the API does not accept such a version next to web search or web fetch tools dated `_20260209` or later.

*The first question.* Could the code execution entry simply be deleted? Dynamic filtering does not depend on it, so an application that only searches and reads can leave it out. This service, however, uses code execution for its own purposes: it analyzes data and draws charts for each report. Data analysis, file processing and visualization are the cases in which the tool belongs in the request.

*The fix.* The team kept the tool and raised its version:

```json
{
  "tools": [
    { "type": "web_search_20260318", "name": "web_search" },
    { "type": "code_execution_20260120", "name": "code_execution" }
  ]
}
```

*Follow-up.* The release checklist now says that any request with `_20260209`-or-later web tools either omits code execution or declares `code_execution_20260120` or later.